**Q: If I hook up a couple of memory stores to one Claude Managed Agents session, how is the agent supposed to know which one is for what?**

Tell it per store. Each memory store entry in the session's `resources` list can carry its own `instructions` string describing the store's purpose. For a shared store of product notes held in a Python variable named `catalog`, the entry could be:

```python
{
    "type": "memory_store",
    "memory_store_id": catalog.id,
    "access": "read_only",
    "instructions": "Brand-wide product guidance. Consult before recommending items.",
}
```

A customer's read-write store in the same session would carry a different string, for example `"This customer's personal preferences."` The list goes to `client.beta.sessions.create` in the Anthropic Python SDK. Memory stores are part of the Claude Managed Agents public beta, so the API may change before general availability.